**What Claude is given before compiling a policy**

To write rules that refer to real fields, Claude needs to know which fields are extracted from content, which placement values (for example `state` or `channel`) are supplied as context, and what shape a rule takes. The Claude Cookbook content moderation guide supplies all of this in one place: the extraction schema, the context schema, and a rule-format spec that includes six compilation rules all travel inside the compiler prompt.